**We've always retried every 5xx and 429 automatically. A failed project delete returned a 5xx with `x-should-retry: false`, though. Which one wins?**

The header wins. When Delete project in the Claude Enterprise Compliance API fails for a project in the new projects experience and the response includes `x-should-retry: false`, don't repeat the call. The retry rules are evaluated first match wins, and this header comes first, ahead of the rule for timeouts and 5xx responses and the rule for 429. A blanket "retry all 5xx and 429" policy is therefore wrong for this endpoint. Have your client read `x-should-retry` before it looks at the status code, and fall through to status-based retries only when the header isn't `false`.